The two founders of a small tutoring company are about to bring on three hires, and they wonder whether all five people can use Claude on a company plan without paying in the first year. Their company is a member of Claude Startups. Under the expansion of member benefits that Anthropic announced on October 6, 2026, members can get a free year of the Claude Team plan with up to five Premium seats.

One condition decides the matter: the free year is only for companies new to Team. If the tutoring company is new to the Team plan, its five people fit within the five-seat limit. If it is not new to Team, this benefit doesn't apply to it.